**A support agent whose toolkit shifts with the case**

A support agent on the Claude API may need a refund tool only after an order is found, and may drop its lookup tool afterward. Rewriting the top-level tool definitions for either step forces a full prompt cache rebuild. Except on Claude Sonnet 5, which lacks the feature, there is a cache-keeping route on Haiku 5.5, Sonnet 5.5 and 5.6, Opus 4.8, 5, 5.5 and 5.6, Fable 5, 5.1 and 5.2, and Mythos 5, 5.1 and 5.2. With the beta header `inline-tools-2026-09-15` or `mid-conversation-tool-changes-2026-07-01`, the agent sends `tool_addition` and `tool_removal` blocks.